**Identical names in a dog-training app's trace**

Someone asks a dog-training app how to stop leash pulling, and the trace lists two entries with the same name. The developer, who traces both the Anthropic SDK and the Claude API with OpenTelemetry, suspects a retry bug.

The pair can be normal. A request's SDK span and its API span share a name, so one call shows up from both sides. Compare the span kind or `service.name` to tell which is which.

A real duplicate has another cause: a second library that also traces the Anthropic SDK. In that case, turn off one of the two. To disable the SDK's spans for a client in Python:

```python
quiet_client = Anthropic(open_telemetry=False)
```

Setting `ANTHROPIC_OPEN_TELEMETRY=false` is the environment variable form. Disabling the other library's tracing works too.